**Tool search and Bedrock's two APIs**

Tool search belongs to Claude's server-side tools and has general availability on every platform: Microsoft Foundry, Google Cloud Vertex AI, Amazon Bedrock, Claude Platform on AWS and the first-party Claude API. Its one restriction concerns the `bedrock-runtime` endpoint on Bedrock. There, tool search runs through the InvokeModel API only, and the Converse API does not support it.